Priya leads a four-person team building a logistics dashboard. She is tired of approving each step Claude Code takes and wants to leave it working through lunch, but she worries about what a session might touch while nobody watches.

What she needs is isolation, which limits the files a Claude Code session can change and what it can reach on the network. It matters most in her exact case: fewer permission prompts, or unattended runs. Claude Code offers six kinds of isolated environment: the built-in sandboxed Bash tool, the sandbox runtime (a beta research preview), a dev container, a custom container, a virtual machine, and cloud sessions. They range from a lightweight per-command sandbox to a fully separate machine. For her unattended lunch runs, the Bash tool alone is not enough, so she should start with a container, a VM, or the sandbox runtime.